# From Interview to Working Guide: How `/legal-clinic:build-guide` Finishes

In Anthropic's claude-for-legal repository, the legal-clinic plugin's `/legal-clinic:build-guide` skill interviews a supervising attorney about one practice area and turns the answers into a guide for student-facing skills. Once the questions are done, the run proceeds in this order.

**The guide is written.** The skill has Claude save it to `~/.claude/plugins/config/claude-for-legal/legal-clinic/guides/<practice-area>.md`, making the `guides/` directory first when it is missing. The instructions are to fill every section from the supervisor's answers, leave a section blank only when the supervisor said to, and invent nothing. The written file, rather than the interview, counts as the skill's output.

**The supervisor learns how to revise it.** Two routes exist: editing the file by hand, or running `/legal-clinic:build-guide` again to revise a section. Several guides can coexist, one for each practice area.

**A test run is offered.** The skill proposes running `/legal-clinic:draft` on a sample client letter under the configured pedagogy posture, the setting (`assist`, `guide` or `teach`) for how much the skill does versus the student. On a yes, Claude is told to simulate the drafting skill reading the new guide and to go through one full cycle, which shows the supervisor what a student would see.

**A brief confirmation appears after writing.** Headed "Guide written," it reports how many custom intake questions, red flags and refer-out criteria were set, the default posture with any overrides, what routes to the supervisor versus the student, and how many cross-plugin skills were wired in.

**Students pick up the change.** Student-facing skills read the guide before producing output, so the new settings reach students the next time they run a clinic command for that practice area.